An aerospace part calls for a supplier registered to AS9100, an automotive part for one registered to IATF 16949, and general work for one registered to ISO 9001. Whichever standard applies, the registration has to be current. That obligation is the certification clause, one of the quality clauses (the conditions a supplier must satisfy before it may ship a part) listed in `quality-clauses.md`, a reference file of the supplier-quote-request skill in Claude for Manufacturing.